**Project ID prefixes: `claude_proj_` and `chan_`**

`claude_proj_` begins the ID of a classic claude.ai project (a bundle of chats), and `chan_` begins the ID of a project in the new projects experience (one ongoing conversation that Claude coordinates). In the Claude Compliance API for Claude Enterprise organizations, the chat, file, and project endpoints that read a project by ID accept either form. Treat these IDs as opaque strings. The project kind should come from `is_coordinated`, which is `true` for the new experience and `false` for classic.